Nobody at the coffee roaster reads the 400-row export of Claude's Slack settings that a developer generates each week. The data is right, but it doesn't say what needs attention.

An audit with the Claude Tag API (beta, Claude Enterprise organizations only) has a final step for this: flag the settings and access that the organization's policy forbids. The policy is the roaster's own, so the developer writes the checks. Two examples are an unapproved channel where Claude is on, and a guest policy of `allow`.

For the first, he compares channels whose `enabled` setting is true against his approved list. For the second, he inspects `guest_policy`. Reading with `include_inherited` set to `true` matters, because a forbidden value may come from the workspace or the Slack defaults, and `sources` names that level.